An inventory of Claude Managed Agents credentials can stay current from credential-level webhooks, even when the action is taken on the whole vault. A credential that is archived along with its vault produces the same type as one archived on its own, `vault_credential.archived`. A credential that disappears because its vault was deleted produces `vault_credential.deleted`, once per credential. New credentials are announced by `vault_credential.created`. Changes to the vault as a resource have three types of their own: `vault.created`, `vault.archived` and `vault.deleted`.